Ravi drafted a change to a Model Context Protocol (MCP) governance page using notes he took in October 2026, and he is not sure those notes still describe who approves what or who may open a pull request.

He should check them against the current MCP Governance Working Group charter, because it was updated after he wrote them. The charter's Changelog records that on 2026-12-17 its change routes and pull request access were matched to current policy. Change routes are the approval paths that each type of governance change follows. Under the charter, pull request creation on the specification repository is limited to members of the `modelcontextprotocol` GitHub organization. Working Group members outside that organization draft from a fork or a repository owned by the group, and an organization member in the group opens the pull request and names the author.